Everything on a regional licensing manager's list of rival drugs came from ClinicalTrials.gov, and he suspects programs in Asia and Europe are missing.

For programs that a US-centered search misses, the asset-comps skill in Anthropic's anthropics/life-sciences repository points to the WHO ICTRP search portal, which pools national and regional registries, then the EU's CTIS, China's CDE drug trial platform (chinadrugtrials.org.cn) and ChiCTR, or Japan's jRCT. For products approved only outside the US, it points to EMA, Japan's PMDA and China's NMPA, or the sponsor's own announcement.

The skill tells Claude to reach these sites through a search and use the address returned, and not to build URLs for them. A site that can't be reached or read is noted in `anomaly_flags`, so that it shows in the report's Gaps, and it isn't counted as searched. The manager can check Gaps for such sites.